A freelance interior designer talks with Claude most days and keeps her client agreements in an online signing service. She wonders whether the two can be connected, so that preparing an agreement and checking on it does not always mean switching to a separate app.

If her signing service is SignWell, the Claude marketplace on claude.com has a plugin for it, listed under the name SignWell. The listing describes it as a "Model Context Protocol server that orchestrates SignWell's e-signature workflows — create, send, track, and manage documents and templates." Model Context Protocol is usually shortened to MCP, and this server exposes its functions as a set of named tools. To connect it, she opens the listing at claude.com/marketplace/plugins/signwell and selects "Add to Claude", which opens in a new tab.